The owner of an online bike shop has budget for only two new Meta ads next month. Her small marketing team keeps debating ideas from gut feeling, and the arguments eat up days. She wonders whether a Claude plugin is meant for people in their position.

Motion Creative Analytics is aimed at marketers. In its Claude marketplace listing, Motion states that it "helps marketers make faster, data-driven decisions about what to create next." The claim rests on what Motion says the plugin does: it links Claude to Meta ad data, surfaces top-performing and declining creatives, and supports research into competitor ad libraries. Those results give the team evidence for choosing its next ads. To try it, she opens claude.com/marketplace/plugins/motion and clicks "Add to Claude."